A telecom's weekly digest summarizes plugin repository checks for managers. One Monday a code nobody has seen before shows up, and the digest prints "unknown" for the whole run.

Validation reports from the Claude Enterprise Plugins API use stable codes, but new ones might be added. The digest can classify any code by the place it occupies:

- `manifest_error_code`: the content could not be validated.
- `error_code` on a `plugin_errors` entry: a synchronization would skip that plugin.
- `error_code` on a warning in `plugin_warnings`: validation found no reason to skip the plugin.

```json
{
  "name": "deploy-helper",
  "error": "The plugin has a top-level bin/ directory.",
  "error_code": "marketplace_sync_bin_directory_not_allowed"
}
```

Found in `plugin_errors`, this entry means a skip whether or not the code is familiar. The digest should print `error` too: when a plugin has several problems, `error_code` belongs to the first, and `error` joins every message.